**Q: I'm new to this. I created an agent with `ant apply` and now want to reword its system prompt. Is there a separate update command, and do I have to fix the deployment that uses the agent?**

Edit the file and run the same command again. With the Anthropic CLI's `ant apply`, that is how any managed Claude Managed Agents resource is changed. In an agent file such as `agents/summarizer.md`, the YAML frontmatter is the configuration and the Markdown body is the system prompt, so change the body and run:

```sh
ant apply
```

With no arguments, it reconciles every file already tracked in `claude-lock.json`, where resource IDs are recorded. The agent gets a new version, and whatever references it is updated in the same run, so the deployment needs no manual fix.